**Verify** is the check for a storage location in Zoom Video SDK BYOS (Bring Your Own Storage), the feature that writes cloud recordings straight to your Amazon S3 bucket. To run it, click **Manage Storage**, then click the **ellipsis** and choose **Verify**. It tests three things: the region, the bucket, and the credentials. The BYOS guide in the partner-built Zoom plugin of Anthropic's knowledge-work-plugins repository gives these steps as part of troubleshooting.